Two consecutive log lines from a gym's class-booking agent confuse its maintainer. The same large token count appears in both, but under a different name each time, and he suspects a bug in his logging.

The logs are showing prompt caching at work on tool definitions, the function descriptions in the `tools` array of a Claude Messages API request. When the last tool carries `"cache_control": {"type": "ephemeral"}`, all tools up to and including it are cached as one prefix, and the response's `usage` reports them in two stages. On the first request, `cache_creation_input_tokens` reflects the token count of all the tool definitions. On subsequent requests within the cache lifetime, which is 5 minutes by default, those tokens appear under `cache_read_input_tokens` instead. The count moving between fields is the expected pattern.